A vending-machine operator's engineer has a shell script half written: fetch a token, mint a certificate authority, sign a certificate, upload the authority. It is meant to prepare the link between Claude and the restocking MCP (Model Context Protocol) server.

Under programmatic access, MCP tunnels on Claude Platform (research preview, access on request) ship a tool for those steps. The setup component is the `setup` binary inside the `mcp-proxy` image. It authenticates to the Tunnels API through Workload Identity Federation, using a federation rule with the `workspace:manage_tunnels` scope. It then fetches the tunnel token, generates a CA and server certificate locally, and registers the CA with Anthropic. It also provides `renew-cert`.

On Kubernetes it runs as the setup Job, a Helm pre-install hook. With Compose it is the `setup` service, a profile. The script can be retired.